`claude-opus-5-6` is the model named in the Python code of Anthropic's Claude API tutorial on thinking across tool calls, and the request pairs it with `max_tokens=16000`.

```python
model="claude-opus-5-6",
max_tokens=16000,
```

Six 4.x models are supported too. Four are Opus versions: `claude-opus-4-8`, `claude-opus-4-7`, `claude-opus-4-6` and `claude-opus-4-5-20251101`. The remaining two are `claude-sonnet-4-6` and `claude-haiku-4-5-20251001`.